`"github"` is the name under which the GitHub MCP server is declared on a Claude Managed Agents agent in this Go setup (beta API). The declaration pairs the name with the URL `https://api.githubcopilot.com/mcp/`. A second struct, the MCP toolset, adds the server's tools to the agent and repeats the same name in `MCPServerName`.

```go
server := anthropic.BetaManagedAgentsURLMCPServerParams{
    Name: "github",
    URL:  "https://api.githubcopilot.com/mcp/",
}
toolset := anthropic.BetaManagedAgentsMCPToolsetParams{
    MCPServerName: "github",
}
```

In `anthropic.BetaAgentNewParams`, the first value goes into `MCPServers`, and a pointer to the second goes into `Tools` under `OfMCPToolset`.